A volunteer at a small local history society keeps a list of every tool the group adds to Claude, along with what each one contains and which outside sites it reaches. The society's secretary has asked to add something that fixes worn archive pictures, and the volunteer wants those details before agreeing.

The tool in question is Photo Restoration, a plugin in the Claude marketplace that restores old or damaged photos from a MegaScenes library. Its listing shows two parts under "What's included." The first, Megascenes Photo Restoration, is the one that connects to megascenes.com. The second is named `photo-restoration` and is described as the part to use when a person asks for a restored photo. The volunteer's entry therefore records two components for the Photo Restoration plugin, with megascenes.com as the site named for the first.